Giving Claude Cowork a browser does not require the Claude in Chrome extension. The Claude Desktop app includes one for Cowork, known as the built-in browser, which Enterprise plans have switched on by default. Its control is under Organization settings > Capabilities. The extension and the built-in browser can each be enabled independently, so an organization may run one, both or neither.